Whenever the wording of a hotel concierge bot needs adjusting, someone opens a Ruby console and types the change by hand. The lead developer would prefer that the bot's definition live in the repository next to the rest of the code, with a single step that pushes it live.

For Claude Managed Agents, that step is `ant apply`, a command of the Anthropic CLI, `ant`. Agents and environments are defined as version-controlled files, and the command syncs them:

```bash
ant apply
```

This is the recommended approach. The Ruby SDK's in-code calls, `client.beta.agents.create` and `client.beta.environments.create`, are meant for situations where resources must be provisioned programmatically, and even then agent creation belongs in setup rather than in the request path. The concierge app's Ruby code is left to start sessions with `client.beta.sessions.create` and the stored agent ID.